**Making the main video follow whoever is talking**

In a Zoom Video SDK speaker view, one participant fills the main video and the rest sit in a thumbnail strip. To change the featured participant without a manual step, the custom video guide in the partner-built Zoom plugin for Claude hands the speaker's ID to `setActiveSpeaker`, doing so only when the event payload carries a `userId`:

```javascript
client.on('active-speaker', (payload) => {
  if (payload.userId) {
    speakerView.setActiveSpeaker(payload.userId);
  }
});
```

The event being listened for here, registered through `client.on`, is `active-speaker`.